**Is the end date included, and what happens if I leave it off?**

*I'm querying a date range of Claude user activity. If my paging runs past midnight with no end date set, does the window shift under me?*

It stays fixed. On List User Activity (`GET /v1/organizations/analytics/users`, Claude Enterprise plan, `read:analytics` scope), an omitted `ending_date` defaults to today, and that value is resolved once, when the first page is served, then reused for the rest of the pagination sequence.

The end is exclusive, so this request covers January 1 through January 31:

```
GET /v1/organizations/analytics/users?starting_date=2026-01-01&ending_date=2026-02-01
```

`ending_date` is a UTC date in YYYY-MM-DD format and is valid only together with `starting_date`. It can be at most today and at most 366 days after `starting_date`.